Kwame edits a science newsletter and wants a one-sentence blurb for each PDF that lands in his folder. He has Python access to Claude on Amazon Bedrock, yet he cannot see where the instruction goes if the file already fills the message.

One user message holds both. Its content is a list with two blocks: a `document` block that carries the PDF and a `text` block that holds the instruction. The `document` block needs `"format": "pdf"`, a `"name"` with the filename minus its extension, and a `"source"` with the file's bytes, read as binary data. For `earth.pdf`:

```python
with open("./earth.pdf", "rb") as f:
    file_bytes = f.read()

content = [
    {"document": {"format": "pdf", "name": "earth", "source": {"bytes": file_bytes}}},
    {"text": "Summarize this document in one sentence"},
]
```

Claude analyzes the entire PDF content and responds to the instruction.